**Does the Anthropic-operated version of Claude on Google Cloud have audit logs at all? Someone on my team said only Google's own version would.**

Your teammate is mistaken. Claude Models on Google Cloud (Anthropic managed), the offering in which Anthropic operates the Claude API for your Google Cloud project, has audit log types. They are listed in an API reference page whose title emphasizes access control, so it is easy to overlook: "IAM permissions for Claude Models on Google Cloud (Anthropic managed)". Open it at https://platform.claude.com/docs/en/api/claude-models-on-google-cloud-anthropic-managed-iam-permissions. Besides the audit log types, the page lists the offering's permissions and roles. To confirm that this is the offering you use, check whether your SDK client name contains `GoogleCloud` (all lowercase in Go).